**Decision guide: where an instruction should live in Claude Code**

Long Claude Code sessions compact, meaning the conversation history is summarized to fit the context window. An instruction's location decides how it comes through that step.

**It must apply for the whole session.** Write it in the project-root CLAUDE.md, or in the project-root `.claude/rules/` directory without `paths:` frontmatter. Claude Code reloads the project-root CLAUDE.md and these unscoped rules from disk after compaction. Auto memory and the plan Claude wrote in plan mode are reloaded from disk as well, while the system prompt and output style simply continue to apply.

**It belongs to a procedure you invoke when needed.** A skill fits, with limits. The bodies of invoked skills are added back after compaction, subject to a per-skill token limit and a total one. A large skill is truncated to the per-skill cap, and when the total budget is exceeded the oldest invoked skills are dropped first. Truncation preserves the start of the file, so lead `SKILL.md` with the instructions that matter most.

**It is generated by a hook.** Timing matters here. Context that a hook added earlier in the session gets summarized along with the rest of the conversation. A SessionStart hook that matches the `compact` source behaves differently: Claude Code runs it and adds its output to the compacted context. Choose that kind of hook when the generated text has to be present after compaction.